The `restock` skill belongs to Anthropic's Small Business plugin (`small-business` in the anthropics/knowledge-work-plugins GitHub repository). It turns what is actually selling into a reorder decision and carries that decision into the books. For each item it computes sales velocity and a conservative stockout date, then sizes the reorder, drafts the purchase order (PO) and the vendor email, and stages a matching entry so the bill can be matched against the PO on arrival. The skill states that no PO is sent and no vendor is emailed without the owner's approval.